**Where workload identity federation is managed in the Claude API**

An organization that manages workload identity federation, abbreviated WIF, through the Claude API works with three kinds of resource. Issuers live at `/v1/organizations/federation_issuers`. Rules live at `/v1/organizations/federation_rules`. The workspaces attached to one rule are nested beneath it, at `/v1/organizations/federation_rules/{federation_rule_id}/workspaces`. Together these three groups of paths make up the Federation endpoints, which belong to the API's organization endpoints and accept only `org:admin` OAuth access tokens.